"How do we know the new prompt is better?" asks the lead of a recipe-translation service built on the Messages API. The team tests against twelve hand-written samples and watches production in a separate dashboard.

Claude's OpenTelemetry traces, which record each request as a series of steps called spans, can be used to build evals from real traffic. Three partner platforms pair observation with evaluation. Arize AI is a unified observability and evaluation platform for AI. Langfuse is an open-source platform for agent observability and evaluation. Splunk is used to observe, evaluate and secure agents.

An Admin adds one as a destination in the Claude Console or with the Admin API. The content mode matters here: the default, Metadata only, omits prompts and responses, so the team chooses Full content. The receiving platform then stores that text under its own access and retention settings, which the team should check.